**Q: I can't approve a plugin submitted to our Claude Enterprise library because it failed a scan. I know the author well. Can I approve it anyway?**

No. On Claude Enterprise plans with **Skill and plugin security scanning** enabled, each submitted version of a skill or plugin is automatically checked for malicious content. A submission that fails the scan can't be approved until the author fixes it and submits again.

Since the check applies to every version, the resubmitted one gets scanned too, as do later updates. You'll find each request's scan result on the "Requests" tab of Organization settings > Plugins & skills, both in the list and inside the opened request.